Halfway to a release deadline, a firmware developer named Tomasz opens a coding session in the Linux distribution on his Windows laptop and sees a notice about his organization's policy. He saves everything in a hurry, expecting to be locked out.

The session will keep running. In Claude Desktop 18.19841.0 or later, each time Claude Code starts in a Code session in WSL (Windows Subsystem for Linux), Claude Desktop asks whether Claude Code applies the organization's Claude Desktop policy values. When the answer is no and a limit from that policy is missing, the session continues and shows a message instead of stopping. Continuing does not mean the limit is in force, so Tomasz should tell his administrator. The administrator fixes the distribution by setting `parentSettingsBehavior` to `"merge"` in the Claude Code managed settings that the distribution uses, and Tomasz then starts a new session to check.